Scholar Sidekick, an MCP plugin listed in the Claude marketplace, exports references in nine formats through its `exportCitation` tool. The formats are BibTeX, RIS, CSL JSON, EndNote XML, EndNote Refer, RefWorks, MEDLINE, Zotero RDF and CSV. EndNote accounts for two of the nine, because both its XML and Refer variants are supported.